**I'm porting a Claude browser agent from Python to TypeScript. Python took `configs=` as a keyword argument, so where does it go now?**

It goes in the options object passed to the driver's constructor. With the beta browser toolset in Anthropic's TypeScript SDK, it looks like this:

```typescript
const browser = new MyBrowser(backend, {
  configs: { read_console: { enabled: true }, navigate: { enabled: false } }
});
```

`MyBrowser` stands for your driver, the `BetaAbstractBrowserToolset20260801` subclass that operates the browser. Each key under `configs` names a member, meaning one browser action, and those names stay in snake_case, as in `read_console`. List just the members you want to change. This snippet needs a class that implements `read_console`; enabling a member the class lacks is a configuration error unless it overrides `execute`.